**I'm assuming all debt shows up as one line under liabilities in the model-builder plugin's balance sheet template. Right?**

No, it is split in two. In the formula reference of the 3-statement-model skill, which belongs to the model-builder plugin in Anthropic's anthropics/financial-services repository, the Current Portion of Debt sits in current liabilities next to Accounts Payable, and Long-Term Debt appears below Total Current Liabilities. Both debt lines come from the debt schedule, while Accounts Payable comes from the working capital schedule. Equity has two lines: Common Stock, and Retained Earnings from the retained earnings schedule. The layout ends with a check that the sheet balances:

```
CHECK: Assets - Liabilities - Equity = 0
```